**`client.beta.organization.workspaces.service_accounts` (Anthropic Python SDK, beta)**

This beta resource manages the service accounts of one workspace. `list` sends GET /v1/organizations/workspaces/{workspace_id}/service_accounts and returns `SyncPageCursor[BetaServiceAccountWorkspaceMember]`, and `add` sends POST to that path. `retrieve`, `update` and `remove` work on /v1/organizations/workspaces/{workspace_id}/service_accounts/{service_account_id}. `add`, `retrieve` and `update` return `BetaServiceAccountWorkspaceMember`, and `remove` returns `ServiceAccountRemoveResponse`.

```python
# client: an SDK client; params: request parameters
accounts = client.beta.organization.workspaces.service_accounts
accounts.list(workspace_id)
accounts.add(workspace_id, **params)
accounts.retrieve(service_account_id, workspace_id=workspace_id)
accounts.update(service_account_id, workspace_id=workspace_id, **params)
accounts.remove(service_account_id, workspace_id=workspace_id)
```